# Who does what: dividing responsibility in browser use

Adopting Claude's browser use tool means accepting a particular split of work between Anthropic and your application. The tool lets Claude navigate, read, and interact with webpages, and it is an Anthropic-defined client toolset: the definitions come from Anthropic and the execution happens on your side.

| Concern | Who handles it |
|---|---|
| Defining the toolset | Anthropic |
| Running the browser | Your application |
| Performing each call | Your application's browser automation |
| Returning results | Your application |

**Execution.** The component that drives the browser and produces results is called the executor. For each `tool_use` block in Claude's response, your application sends one result inside a `user` message, always echoing `toolset_name`:

```json
{
  "type": "tool_result",
  "tool_use_id": "toolu_01NRLabsLyVHZPKxbKvkfSMn",
  "toolset_name": "browser",
  "content": [{ "type": "text", "text": "Navigated to https://example.com/docs" }]
}
```

**Data.** Since the tool is client-side, Anthropic neither runs the browser actions nor retains page content beyond standard API handling. The tool is eligible for zero data retention (ZDR), subject to restrictions on Covered Models.

**Risk.** The pages are live, which makes their content untrusted input and gives Claude's actions real effects. Reviewing the tool's security considerations before deployment falls to you.

**A different split.** The web fetch tool and web search tool are server tools, so the Claude API runs them and you have no browser to operate. They are the lighter choices when the job is limited to reading pages you can point Claude to or finding sources on the web.